**Avoid a gap between old and new buckets**

New Sealed Safety Data can end up in Anthropic-managed storage if an Enterprise Frontier Safeguards workspace is detached from its old Amazon S3 bucket before being given a new one. In this beta feature, the safe path is a direct swap. Once the replacement bucket is created and connected, open every workspace that uses the old bucket in the Claude Console and choose the replacement under **Sealed Safety Data storage**.